**"Idle" means the agent has finished its turn, right? (Claude Managed Agents, C# SDK)**

Only sometimes. An idle event whose `StopReason.Value` is `BetaManagedAgentsSessionRequiresAction` doesn't end the loop, so keep reading. In the beta API (`client.Beta`), exactly two situations mark the loop as done: a `BetaManagedAgentsSessionStatusTerminatedEvent`, or a `BetaManagedAgentsSessionStatusIdleEvent` with any other stop reason. Print the idle event's `StopDetails` as well, since it can show a refusal.

```csharp
bool done = false;
await foreach (var e in stream.Enumerate())
{
    switch (e.Value)
    {
        case BetaManagedAgentsSessionStatusIdleEvent idle:
            Console.WriteLine($"Idle: {idle.StopReason.Type.Raw()} {idle.StopDetails}");
            done = idle.StopReason.Value is not BetaManagedAgentsSessionRequiresAction;
            break;
        case BetaManagedAgentsSessionStatusTerminatedEvent:
            done = true;
            break;
    }
    if (done) break;
}
```

The `stream` variable is the session's open event stream.